**Q: My classification prompt has a long paragraph listing every field I want back from Claude. Does that list have to live in the message?**

With structured outputs, the field names can live in the schema instead. The feature makes Claude's response follow a schema sent with the request, and in this Python SDK request the user message is only an instruction plus the feedback:

```python
class Classification(BaseModel):
    category: str
    confidence: float
    tags: list[str]
    sentiment: str


feedback_text = "Great product, but the delivery was slow."
response = client.messages.parse(
    model="claude-opus-5-6",
    max_tokens=1024,
    output_format=Classification,
    messages=[{"role": "user", "content": f"Classify this feedback: {feedback_text}"}],
)
```

Nothing in the message mentions category, confidence, tags or sentiment. Those four names appear only in the Pydantic `Classification` class passed as `output_format`, and that class is what tells `claude-opus-5-6` which fields to return.